**We're a small shop with a sale coming up, and I'm brand new to all this. Which part of the Bolta for Social Media plugin does the everyday work, and what can it cover?**

The component you want is the one named bolta, which the plugin's Claude marketplace listing describes as running social media in Bolta. For your sale, it runs campaigns of 1-4 weeks, which are meant for a launch or a sale. Day to day, it drafts posts in your voice, posts weekly with Bolta routines, and answers comments. It is also used to set up voice and to decide what waits for your yes. By default, the plugin sends nothing out until you say yes.